# Review comments: an AWS provider list for Claude Code

The pull request restricts managed machines (Claude Code v2.1.285 or later) with `allowedProviders`, the setting that names the services a machine may reach Claude through. The team uses Claude Platform on AWS, and it also runs Amazon Bedrock sessions that use the Mantle endpoint alongside the Invoke API.

Proposed `managed-settings.json`:

```json
{
  "allowedProviders": ["bedrock", "aws"]
}
```

**Comment 1.** `"aws"` isn't a provider name. Claude Code would drop and report it, then enforce what remains, leaving only `"bedrock"`. The value for Claude Platform on AWS is `"anthropicAws"`. Mistakes of this kind can be worse: if every entry were unrecognized, or the array were empty, all providers would be refused and Claude Code wouldn't start on the machine.

**Comment 2.** `"bedrock"` alone doesn't cover the Mantle sessions. Running Mantle next to the Invoke API counts as using both providers, so add `"mantle"`.

**Comment 3.** No extra entries are needed for Bedrock's regional, FIPS, or private endpoints. Each cloud provider's value already includes those as part of the provider's own service.

**Comment 4.** For future edits, the other accepted names are `"anthropic"`, `"vertex"` for Google Cloud's Agent Platform (previously Vertex AI), `"foundry"` for Microsoft Foundry, `"anthropicGoogleCloud"` for Claude Models on Google Cloud (Anthropic managed), `"customEndpoint"`, and `"gateway"` for a Cloud gateway sign-in.

Approved with this content:

```json
{
  "allowedProviders": ["bedrock", "mantle", "anthropicAws"]
}
```